**Q: I fetched one of our Claude Tag Slack channels through the API and the `model` setting came back null. Does that mean the channel has no model at all? Did something get wiped?**

A null there means the setting is not set on the channel and is inherited. The Claude API's beta Get Slack Channel endpoint (`GET /v1/organizations/claude_tag/slack_channels/{id}`) has an optional query parameter, `include_inherited`. When you leave it out or set it to `false`, the `settings` object holds only what the channel itself stores, so anything the channel doesn't define shows up as null. To see what applies in the channel after the settings levels above it are taken into account, repeat the request with `include_inherited=true`.